**Q: Since the Claude Code Security Reviewer comes from Anthropic, I figured its code is under some proprietary license. True?**

No. The anthropics/claude-code-security-review repository, which contains the Claude Code Security Reviewer GitHub Action, is released under the MIT License. The README states "MIT License" and refers readers to the repository's `LICENSE` file for details. The license is a separate matter from what the action needs in order to run: its `claude-api-key` input is required, and that Anthropic API key must be enabled for both the Claude API and Claude Code usage.